A junior equity analyst is filling in a valuation model. On some days he needs a whole statement and on others a single line. He also needs segment figures, prices and capitalization.

The Claude marketplace plugin S&P - Deterministic Retrieval, which gives structured access to S&P Global data, has a tool named for each of those five needs:

```
get_financial_statement_from_identifiers
get_financial_line_item_from_identifiers
get_segments_from_identifiers
get_prices_from_identifiers
get_capitalization_from_identifiers
```

The statement and the line item have separate tools, which matches the analyst's two kinds of days. All five names share the `_from_identifiers` ending that most of the plugin's tools use. Kensho built the plugin, and its listing names financial analysis among the uses for which it calls the plugin ideal.